Minutes Conversation Memory, a Claude marketplace plugin, lists tools that can be sorted into three groups. Capture is covered by `start_recording`, `stop_recording`, `start_dictation`, `stop_dictation`, `start_live_transcript`, `process_audio`, `add_note`, `get_status` and `list_processing_jobs`. Retrieval is covered by `list_meetings`, `search_meetings`, `get_meeting`, `search_context`, `get_moment`, `get_screen_context` and `activity_summary`. People and analysis are covered by `get_person_profile`, `relationship_map`, `track_commitments`, `research_topic`, `consistency_report`, `get_meeting_insights`, `list_voices` and `confirm_speaker`.